**The ASCII rule for `.ps1` files in claude-for-msft-365-install**

The `.ps1` files in Anthropic's claude-for-msft-365-install plugin must be pure ASCII, and `scripts/check.py` enforces this. The plugin's `verify` skill gives the reason. Windows PowerShell 5.1 reads a `.ps1` file with no byte order mark (BOM) as ANSI. An em dash then decodes to mojibake, meaning garbled characters, that contains `"`, which terminates a string and breaks the parse. `clear-addin-cache.ps1` shipped broken this way, and no macOS check caught it.